A developer can resend every message faithfully and still have the conversation altered before it reaches the Claude API. This happens when something in the middle rewrites the request. The developer might have no view of that edit and no means of correcting it, yet it is their history that changed, and on models with preserved thinking, changed history can make the thinking after it invalid. If you maintain a library, proxy or gateway that carries other people's requests, your rewrites are the edits in question.